Four inputs can bring new URLs into a Claude Managed Agents (beta) session in a form the agent may fetch: custom tool results, fetched pages, search results and end-user text. So the requirement that an address appear in the session before `web_fetch` opens it only lowers the odds of injected text assembling a URL with private data. Developers who know the Messages API's comparable rule should note that its accepted sources differ. The setting that must remain in place alongside the rule is `allowed_domains`.